`fastMode: true`, when saved in Claude Code's settings, normally makes new sessions on a supported model start in fast mode, the option that gives speed at a higher cost per token. Fable 5.2 has an extra requirement. For that model, the saved value turns fast mode on only if the person also ran the `/fast` command while using Fable 5.2. The stored key alone isn't enough for a Fable 5.2 session to begin with fast mode on.